Two Claude models sit behind a golf-scorecard reader, one on each resolution tier, yet its Python code computes one target size for both. Anthropic's reference helper needs limits that match the model being called:

```python
import math

def count_image_tokens(width, height):
    return math.ceil(width / 28) * math.ceil(height / 28)

def resized_size(width, height, max_edge=1568, max_tokens=1568):
    def fits(w, h):
        return (
            math.ceil(w / 28) * 28 <= max_edge
            and math.ceil(h / 28) * 28 <= max_edge
            and count_image_tokens(w, h) <= max_tokens
        )

    if fits(width, height):
        return (width, height)
    if height > width:
        resized_h, resized_w = resized_size(height, width, max_edge, max_tokens)
        return (resized_w, resized_h)
    aspect_ratio = width / height
    lo, hi = 1, width
    while lo + 1 < hi:
        mid = (lo + hi) // 2
        if fits(mid, max(round(mid / aspect_ratio), 1)):
            lo = mid
        else:
            hi = mid
    return (lo, max(round(lo / aspect_ratio), 1))

print(resized_size(1075, 1520))  # (924, 1307)
print(resized_size(1075, 1520, max_edge=2576, max_tokens=4784))  # (1075, 1520)
```

The defaults, `max_edge=1568` and `max_tokens=1568`, describe the standard tier. High-resolution-tier models need `max_edge=2576` and `max_tokens=4784`. Here `max_tokens` is the visual token budget, at one token per 28×28 pixel patch. The second call returns its input unchanged, which means the scan already fits that tier and needs no resize.